**`outcome_id` and `processed_at` on `user.define_outcome` (Managed Agents, Amazon Bedrock, beta)**

`outcome_id` is a field of the stored `user.define_outcome` event in the Managed Agents events API on Amazon Bedrock. The server generates it, and it begins with `outc_`. The `span.outcome_evaluation_*` events and the session's `outcome_evaluations` list refer to the outcome by this ID. The same event's `processed_at` holds the arrival time while the outcome waits, and afterwards the time the server processed the event. Sending `user.define_outcome` on Amazon Bedrock is rejected with a 400 error, because the platform does not support outcomes.